**The `description` field of a Managed Agents custom tool**

A custom tool's `description` is by far the most important factor in tool performance in Claude Managed Agents (beta), so make it extremely detailed. Aim for three to four sentences per tool, and write more if the tool is complex. Cover what the tool does, when to use it and when not to, what each parameter means and how it affects the tool's behavior, and any important caveats or limitations.